**`-r` on a create command**

`-r`, long form `--raw-output`, prints a string result without quotes, following jq semantics. Combined with `--transform id` on an `ant` CLI create command, it outputs the bare ID of the new Claude API resource, ready for command substitution. It affects the output only when the transformed result is a string.

```sh
AGENT_ID=$(ant beta:agents create --name "My Agent" --model '{id: claude-sonnet-5-6}' \
  --transform id -r)
```

The `beta:` prefix marks agents as a beta resource.